Organizations that have completed an Anthropic verification program, such as the Cyber Verification Program, gain a second way to reach the capabilities of Claude Fable 5.2. That second model has the same capabilities as Claude Fable 5.2 and differs in who may use it, since Claude Fable 5.2 is open to all Claude API customers. Its name is Claude Mythos 5.2, and its Claude API ID is `claude-mythos-5-2`.